**`Managed settings drop-in directory could not be read:`**

This Claude Code message concerns `managed-settings.d/`, the directory that holds drop-in files for an organization's managed settings. Claude Code reports it when that directory exists but can't be listed, and the underlying error follows the colon. It takes the place of the parse error, `Managed settings document could not be parsed as a JSON object`, which applies to a document whose contents can't be parsed.